`AnthropicRolesAssumeWithExternalIdAndPurpose` is the trust statement that decides who may assume the transcripts and review roles for a customer-held Amazon S3 bucket with Enterprise Frontier Safeguards (EFS) on Claude Platform. The caller must be an Anthropic role in AWS account 804820989669, matching `anthropic-storage-broker-*` for the transcripts role or `anthropic-review-broker-*` for the review role. Each policy also checks Anthropic's AWS organization ID through `aws:PrincipalOrgID`, the external ID, and an allowed source identity. Roles under a path are excluded:

```yaml
ArnNotLike: {"aws:PrincipalArn": "arn:aws:iam::804820989669:role/*/*"}
```